**`response.usage.input_tokens` covers only uncached input**

`response.usage.input_tokens` reports how many uncached tokens a Claude API request used, and those tokens are billed at full cost. It does not include tokens served from the prompt cache. Those have their own counter, `response.usage.cache_read_input_tokens`, and cost less, at a price that differs from model to model.

```typescript
console.log(response.usage.input_tokens);            // uncached, full cost
console.log(response.usage.cache_read_input_tokens); // served from cache, lower cost
```